Reading the exact prompt text that Claude Haiku 4.5 runs with in Anthropic's own products takes one link. The published text is scoped to claude.ai and the Claude apps, which are the surfaces where the model uses it. It is filed under release notes, in the system prompts overview, and the Claude Haiku 4.5 entry is at https://platform.claude.com/docs/en/release-notes/system-prompts/overview#claude-haiku-4-5.